# Timeline: the fictional incident INC-2027 in Anthropic's On-Call Kit

The GitHub repository anthropics/oncall-kit carries a corpus of invented incident threads that serve as test fixtures. One of them lives at `test-fixtures/corpus/threads/INC-2027.md`. Its heading reads "INC-2027 — 2026-06-18 (FICTIONAL — test fixture)", so nothing in it describes a real outage. The file is written as a chat thread, and it moves through an incident in five messages.

1. **Alert.** At 11:05 on 2026-06-18, a bot account named `alerts-bot` posts: "`runner-capacity` firing on gpu-pool."
2. **Symptom.** An engineer, Priya Shah, reports that the gpu-pool agents are crash-looping and that the node image was bumped the night before.
3. **Diagnosis.** She names the cause: "driver 535 vs toolkit expecting 550 — mismatch." She adds, "never seen this one before."
4. **Fix.** She pins the driver version in the pool config, and the agents begin joining again.
5. **Resolution.** In a message stamped `[+63m]`, she marks the incident resolved and flags that this is the "first time we've seen a driver/toolkit mismatch; not sure if pattern or fluke."

Only two of the messages carry time markers: the opening alert has a date and clock time, and the closing message has the relative offset. Apart from the bot, Priya Shah is the only participant, and Claude does not post in the thread. The thread ends with the question of recurrence left open, since the engineer cannot say whether the mismatch is a pattern or a one-off.

Like the repository's README, the file opens with a "Copyright 2026 Anthropic PBC" comment and an Apache-2.0 SPDX license identifier.